A warehouse inventory bot on Claude Haiku 5.5 switches reasoning off for quick stock lookups. It also attaches the same setting to every request so that reasoning invalidated by a history edit gets discarded. The quick lookups all come back as 400 errors.

The conflict is between `block_binding` and the thinking type. On Claude Haiku 5.5, `block_binding` works only with adaptive thinking:

```
thinking: {"type": "adaptive"}
```

The model does accept `thinking: {"type": "disabled"}` at effort `high` or below, but combining that type with `block_binding` is rejected with a 400. As a result, the `"drop_block"` mode, which discards `thinking` blocks whose preceding conversation has changed, isn't available while thinking is disabled.

The bot can omit `block_binding` on its disabled-thinking turns and keep the history append-only. Alternatively, it can use adaptive thinking on any turn that needs `"drop_block"`.